SEP-1686 (created 2025-10-20) noted a second way for Model Context Protocol (MCP) servers to handle workflow APIs without tasks. If active task polling is not needed, the server can fully wrap the workflow API in a single tool call that polls for the result itself. The proposal described the implementation cost as undesirable, since an MCP server built this way exists only to poll other systems.